Priya maintains a Model Context Protocol (MCP) repository and is good at keeping schedules honest. She would like to help coordinate a specification release, but she assumes someone has to tap her on the shoulder first.

SEP-3398 (Release Cycle Updates), an MCP Process proposal created 2026-09-17 and accepted 2026-10-14, defines the role she wants: release manager. Every MCP specification release has two of them, a primary and a secondary. Candidates are Maintainers, and they put themselves forward, so Priya self-nominates.

The Core Maintainers then vote. She is selected only with affirmative votes from more than half of all eligible Core Maintainers. The threshold counts every eligible voter, and exactly half is not enough. Voter eligibility follows the proposal's rules on voting and recorded outcomes.